**Effort levels in Remote Control and `-p` runs of Claude Code**

Remote Control connects a phone or browser to Claude Code, and it includes an effort control for choosing how much the model reasons. A level picked there applies to that session only. The same limit holds for `-p` runs: when you set a level with `/effort` in one, Claude Code applies it to that session and does not save it as your default.